Keeping tooling and workflows consistent across several projects or teams is easier when Claude Code customizations can be shared. Anthropic's coding tool has an extension format for this, able to carry custom slash commands, specialized agents, hooks and MCP servers and to be passed between projects and teams. These extensions are called Claude Code plugins.